Claude Code users looking for ClickHouse best practices packaged as skills can find them in the Claude plugin marketplace. Those skills do not come alone, since the same package also carries rules and MCP. All three components belong to one entry, the Claude Code plugin listed under the name ClickHouse, whose listing says it connects Claude to ClickHouse Cloud databases.